A support-ticket classifier built on Claude has an eval with 80 cases. After several rounds of reading every failure and patching the prompt, the score looks excellent, yet the developer doubts that new tickets will fare as well.

The Claude API eval hill-climbing workflow guards against this by splitting the prompt set. The analyzer, which reads transcripts to propose changes, will by design fix the specific cases it sees. A score on those cases reflects overfitting, so the reported score must come from cases the analyzer never read.

The default split is train and test. The analyzer reads train transcripts each round. Test cases are scored every round and never opened by the analyzer, and their score picks the winning round and serves as the headline. The split is drawn at random, stratified by `tags[0]` (a case's primary grouping tag), never by baseline score. `_state.json` holds the IDs as `train_ids` and `test_ids`.